Parsing code for Access Transparency events should send two shapes down one path: a JSON key that is not there at all, and the same key holding `null`. The first shape is what the Compliance API Activity Feed actually produces for an event without a leaf (an entry in the beta transparency log), since it omits the key entirely. Handling both alike is what makes a verifier robust. The key in question is `transparency_log_leaf_index`.